A studio is rewriting its game server's admin assistant in Rust. The earlier TypeScript version had an SDK helper that executed Claude's tool calls and looped until an answer arrived, and the team budgeted no time for rebuilding that behavior.

That helper is the tool runner, a beta feature that handles the agentic loop, error wrapping and type safety. It is available in the Python, TypeScript, C#, Go, Java, PHP and Ruby SDKs. Anthropic's Rust SDK doesn't have a tool runner.

Rust code uses the manual loop, in which the application handles tool calls, tool results and conversation management. For the studio, that means scheduling the work the runner used to do: checking whether Claude requested a tool use, running the tool, sending the result back, and repeating until Claude returns a message without a tool use.